A non-lawyer who is about to accept a settlement without an attorney's review receives a one-page summary to take to an attorney. The page sets out the matter, the exposure at stake, the status on the settlement authority ladder, what could go wrong and questions to raise before accepting. It also lists the proposed terms: dollar, structural, release scope, confidentiality and non-disparagement. Claude produces this brief under the `matter-update` skill in the litigation-legal plugin of anthropics/claude-for-legal.